**Keeping users informed without turn-scoped messages**

Users waiting through a long run of tool calls still need news from a Claude agent, even in a setup that cannot send turn-scoped system messages. Those messages, marked `"clear_at": "next_user_message"` on the Claude API, let an application remind the agent only after it has gone quiet. Where they are unavailable, the developer writes the request ahead of time, asking for regular updates in the system prompt.